Renaming a Managed Agents memory on Amazon Bedrock is done with an update request, and the memory keeps the same `id` afterward. For example, a memory stored at `/drafts/plan.md` can move to `/final/plan.md` with a POST to `/anthropic/v1/memory_stores/{memory_store_id}/memories/{memory_id}` carrying this body:

```json
{"path": "/final/plan.md"}
```

The field responsible is `path`, an optional string-or-null body parameter of the beta Update a Memory endpoint. An update sent without it changes nothing about where the memory lives.